Claude Desktop for Linux is the Linux version of the Claude Desktop app, the application whose Code tab holds Claude Code. It is in beta. The distributions it is offered for are Ubuntu and Debian, and it can be installed either through apt or from a .deb package.